**Exact commands to kill a leftover `claude-swarm` tmux session?**

That session holds the teammate panes of a Claude Code agent team (experimental) whose lead was started outside tmux. First list tmux's sockets and look for `claude-swarm-` followed by the lead's process ID:

```bash
ls "${TMUX_TMPDIR:-/tmp}/tmux-$(id -u)/"
```

Next, confirm the lead has exited, replacing `<lead-pid>` with the ID from the socket name:

```bash
ps -p <lead-pid>
```

Continue only if the output is just a header line. If a process is listed, skip that socket so you don't end a team that's still running. Then end the session with the same ID:

```bash
tmux -L claude-swarm-<lead-pid> kill-session -t claude-swarm
```

The message `no server running` means the session has already ended.